To save typing, Viktor wrote one function that builds the reply for every event callback in his support-desk agent. It always fills in the same keys, whether a tool is about to run or has just finished.

That design does not match the Python Agent SDK (`claude-agent-sdk`). A hook returns event-specific data under the `hookSpecificOutput` key, whose type is `HookSpecificOutput`. This is a discriminated union of `TypedDict` types, one per event, and the `hookEventName` field determines which other fields are valid. With `"PreToolUse"`, `permissionDecision` is valid. With `"PostToolUse"` it is not part of the type, while `updatedToolOutput` is. Viktor should build each reply for its own event:

```python
before = {"hookSpecificOutput": {
    "hookEventName": "PreToolUse",
    "permissionDecision": "deny",
}}

after = {"hookSpecificOutput": {
    "hookEventName": "PostToolUse",
    "additionalContext": "Ticket data is from the nightly export",
}}
```